Farid administers cloud access for a publishing house. A colleague asks him for an Anthropic API key in order to register a customer, but the team works through Claude Platform on AWS, and Farid has AWS credentials to hand.

Those credentials are what the call uses. On Claude Platform on AWS, a curl request to Create User Profile, the endpoint that registers an end customer, is authenticated with AWS SigV4 request signing rather than an Anthropic API key:

```bash
curl https://aws-external-anthropic.$AWS_REGION.api.aws/v1/user_profiles \
    -H 'Content-Type: application/json' \
    -H 'anthropic-version: 2026-10-21' \
    --aws-sigv4 "aws:amz:$AWS_REGION:aws-external-anthropic" \
    --user "$AWS_ACCESS_KEY_ID:$AWS_SECRET_ACCESS_KEY" \
    -H "x-amz-security-token: $AWS_SESSION_TOKEN" \
    -H "anthropic-workspace-id: $ANTHROPIC_AWS_WORKSPACE_ID" \
    -d '{"metadata": {}, "name": "Example User"}'
```

`--user` carries the access key ID and secret key, `x-amz-security-token` carries the session token, and `anthropic-workspace-id` names the workspace. `$AWS_REGION` appears in both the hostname and the signing string.